**`tools.mcp_toolset` in `anthropic_beta_agent`**

`tools.mcp_toolset` is the nested schema for an MCP toolset entry, meaning the tools that come from an MCP server, in the `anthropic_beta_agent` data source. That data source reads a Claude Managed Agents agent and ships in the Anthropic Terraform provider, currently in public beta. The entry has three read-only attributes:

```
tools.mcp_toolset
  configs          (Attributes List)
  default_config   (Attributes)
  mcp_server_name  (String)
```

Each has a different type: `mcp_server_name` is a string, `default_config` is a single nested object, and `configs` is a list of nested objects.